Amazon Bedrock (bedrock-runtime) supports the Claude memory tool, which lets Claude keep files across conversations in storage that the application runs. Its terms match those of the other two AWS options, Amazon Bedrock and Claude Platform on AWS. In all three cases the tool is reached through the Messages API, its status is Available, and all models can use it.